**`"summarized"` display on Claude Opus 5.6 and Claude Sonnet 5.6**

In the Claude API, `"display": "summarized"` in the `thinking` parameter requests summary text in thinking blocks, but on Claude Opus 5.6 and Claude Sonnet 5.6 it doesn't guarantee text in every block. Both models can still return an empty thinking block with this setting, and that can happen in a response that ends normally. The response's `stop_reason` is the field to check: it tells you whether a refusal or the output limit cut the reasoning off.

```json
"thinking": { "display": "summarized" }
```